**Once our developers build an agent with the Claude Agent SDK, we have to host it ourselves, correct?**

No, self-hosting is one of two choices. Anthropic's guide "The AI investment firm" says a firm can run agents built with the Claude Agent SDK (software development kit) in its own environment, or it can have Anthropic host them through Claude Managed Agents. Bear in mind that the guide labels Claude Managed Agents as beta. An investment firm with a reconciliation agent, for example, could take either route.